An OAuth app that sends email or creates drafts in Zoom Mail relies on the `mail:write` scope, while reading mailbox data is covered by `mail:read`. Admin-level access has its own pair, with `mail:read:admin` for reading and `mail:write:admin` for writing. These four make up the required scopes table in `zmail-sdk.md`, the Zoom Mail Integration reference in the Zoom plugin for Claude from Anthropic's knowledge-work-plugins repository.